**Q: If I ask an AI to design our team's roster, what stops it from giving itself the important decisions?**

The prompt tells it not to. The roster prompt in Claude Academy's course "Building Effective Human-Agent Teams" closes with these instructions:

```
Keep every decision that needs judgment with a person and say which ones those are. Finish with the one-sentence north star you think this team is working toward, so I can correct it.
```

The AI is asked both to leave judgment calls with people and to identify those calls, so you can see them. The north star, the goal the team works toward, is requested as a single proposed sentence for you to correct. That fits the course's rule that humans always set the north star.